**Troubleshooting: Claude API prompt cache reads have dropped to zero**

*Symptom.* Prompt caching is on, yet the Claude API seems to process the whole prompt again. Prompt caching only helps when the prefix (the repeated start of the prompt: tools, system prompt and earlier messages) matches what was written to the cache. Work through these causes.

**1. Something dynamic sits at the top of the system prompt.** A timestamp or a request ID there makes every request's prefix different, so nothing matches the stored entry. Reorder the prompt: static content goes first, an explicit cache breakpoint (a `cache_control` marker on a block) closes it, and the values that vary move after it, into the newest user turn.

**2. Request settings differ between calls.** A change to the tools, the thinking configuration, the effort or the model invalidates some or all of the cache. Calls meant to share a cache should use one model with fixed settings.

**3. The entry expired.** By default an entry lasts five minutes, and each read refreshes it. If the application sat idle for more than five minutes, the next request meets a cold prefix and pays to process it in full. A miss that appears only after quiet periods points to this cause, and nothing in the request needs to have changed.

**4. No cause is visible.** Use cache diagnostics, which shows what changed.

The pattern of misses helps separate the cases. A miss on every request suggests a dynamic field in the prefix. A miss that starts when a request uses another model, tool list or effort level suggests a settings change. A miss on the first request after a pause suggests expiry.